**File Playback Versus Generated Tone in the Zoom Plugin's VirtualMic**

The Send Raw Audio example in the Zoom plugin, part of Anthropic's knowledge-work-plugins repository, lists four reasons to inject audio into a Zoom Video SDK session: custom content through a virtual microphone, text-to-speech output, pre-recorded playback, and an audio effects/processing pipeline. Its Windows C++ class `VirtualMic` can fill each outgoing buffer in two ways.

| | PCM file | Sine wave |
|---|---|---|
| Used when | The file stream is open and good | Otherwise |
| Set up by | `SetAudioFile()` | Nothing |
| Content | The file's audio | 440 Hz, the note A4 |
| Continuity | Rewinds when a read returns no data | A static phase counter |

The file branch loops its audio. When a read yields nothing, it resets the stream, seeks to the beginning and reads again:

```cpp
if (!hasData) {
    m_fileStream.clear();
    m_fileStream.seekg(0);
    m_fileStream.read(buffer, BYTES_PER_CHUNK);
    hasData = m_fileStream.gcount() > 0;
}
```

The other branch calls `GenerateSineWave(buffer, SAMPLES_PER_CHUNK, 440)`. That helper computes each 16-bit sample as amplitude × sin(2π × frequency × t), with the amplitude fixed at 16000, roughly 50% volume. Its phase counter grows by the number of samples in each chunk, so the tone carries on from one chunk into the next.

From there the two branches meet. Either way, a chunk is 640 16-bit samples covering 20 ms at 32000 Hz, and it is passed to `m_sender->send(buffer, BYTES_PER_CHUNK, SAMPLE_RATE)` for as long as the sending flag is set and the sender pointer is valid. Any `ZoomVideoSDKErrors` result other than `ZoomVideoSDKErrors_Success` is written to the console.